An application that moderates user-generated content with Claude, and that doesn't need each decision in real time, has a way to spend less. It can gather multiple messages, include all of them in the context of a single prompt, and have Claude identify the ones that warrant moderation. This approach is called moderating messages in batches, or batch processing. Lower cost is the reason to choose it.